A brewery's operations team wrote a Claude skill for formatting batch records, and staff say they use it daily. Yet the monthly report shows fewer distinct skills per person and less spend on that skill.

The gap can come from missing names. For chats reached by the session change of November 20, 2026, the Claude Enterprise Analytics API did not get the names of some skills that Anthropic did not make, such as an organization's own. Two endpoints showed the effect:

- In List User Activity, `distinct_skills_used_count` could leave out these skills, so it could be lower when added across the `chat` and `sessions` objects of `chat_cowork_unified_metrics`.
- In Get Skill Usage, spend could leave out these chats. `estimated_overage_spend` could be lower, and `attributed_list_price` could be lower or `null`.

The report should accept `null` prices and flag these figures as possibly low.